Debugging a failed connection, Amara wants to know which command a Claude Code plugin uses to launch its MCP (Model Context Protocol) server. She runs `claude mcp get` and sees `Command: stdio` and `DB_URL=[REDACTED]`, and she assumes the configuration is corrupted.

The output is deliberate. `claude mcp get` hides the values configured for a plugin's stdio or WebSocket server because they can carry credentials. For a stdio server, it prints `Command: stdio` and each environment variable as `NAME=[REDACTED]`. For a WebSocket server, it prints `URL: ws` and each header as `<name>: [REDACTED]`, and `claude mcp list` shows `ws` where the URL would be.

To read the real settings, Amara finds the plugin on disk and opens its `.mcp.json` or `plugin.json`, the two files where a plugin can define MCP servers.